Content that an app draws from another website can change with no new permission request from Claude. Updates to the app itself are handled differently: each one, including edits the user makes personally, leads Claude to ask again, because a granted permission applies to the current version alone. These rules govern Mac and Windows apps made from Claude artifacts through "Install as app."